The operator agent in Qonto's banking and bookkeeping app runs on Claude and can draft client invoices in bulk, with the customer confirming before they are sent. In Anthropic's Qonto case study, one customer who manages 500-plus invoices a month for 550 clients tried it on his whole billing file to see whether it could produce the batch in one shot, and it did. When the case study was written, he was weighing a move of his entire client base to Qonto.